**Fetching Claude Academy enrollments that changed within a time window**

To read only the Claude Academy enrollments changed in some period, sort the Admin API request `GET /v1/organizations/academy/enrollments` with `order_by=updated_at` and give timestamps that carry a time zone, like `2026-10-08T18:04:10Z`. The end of the window goes in `updated_at[lte]` or `updated_at[lt]`. Expect that results may include enrollments whose last change falls a little earlier than the start, which goes in `updated_at[gte]` or `updated_at[gt]`.